**A customer unlinked but may return next quarter. Can we keep serving them meanwhile, and do they start over later?**

You can serve them, and they don't start over. In Linked billing, part of the Claude Platform OAuth beta, an unlink ends the connection and leaves the customer's user profile in place, where it shows as **Unlinked**.

During the gap, send their requests with `bill_to: "self"`. You pay for that usage yourself, because requests that bill the customer are refused.

When they come back, send them to approve with the profile that they already have. No unlink is needed, as the connection has ended. Avoid creating a second profile for them, since that would split their usage history.